**Reviewing a GitLab merge request in its own worktree**

Kwame's company hosts its code on GitLab. To review a colleague's change with Claude Code without disturbing his half-finished branch, he used to look up the branch name, create a separate git working copy by hand and start Claude there.

Claude Code 2.1.233 (August 14, 2026) shortened that routine by adding GitLab merge request URL support to the `--worktree` flag. A git worktree is the kind of separate working copy he had been building manually. Kwame now passes the merge request's address to the flag:

```bash
claude --worktree <merge-request-url>
```

The same release added that support to the `claude agents` view, where merge requests display as `!N`, with N being the merge request number. His colleague's merge request 87 appears there as `!87`.